**For one experiment I'd like a different system prompt on my Claude Managed Agents run. Is editing the agent the only way?**

It isn't. Under the beta `managed-agents-2026-04-01`, `model`, `system` and `tools` are defined on the agent, as top-level fields of `POST /v1/agents`:

```json
{
  "name": "Code Reviewer",
  "model": "claude-opus-5-6",
  "system": "You are a senior code reviewer. Be thorough and constructive."
}
```

A `tools` array sits at that same top level. For a change limited to a single run, use the `agent_with_overrides` form of the `agent` field in `POST /v1/sessions`. The override can cover the model, the system prompt or the tools, and it holds for that session only. The agent still has to exist before the session is created.